**Can I divide "Your spend" by "Tokens" to get a customer's rate?**

*Trying to work out what linked customers pay per token from the Claude Console User profiles page.*

That ratio won't give you their rate. **Your spend** is your own cost for the profile's requests, before Anthropic applies any credits. With Claude Platform OAuth linked billing (beta), a request that the customer pays for adds to **Requests** and **Tokens** and adds nothing to **Your spend**. The token count can therefore keep rising while the spend figure stays where it was, and the two numbers don't cover the same set of costs.

The page displays neither what the customer paid nor the customer's rates.